One blank remains in the workflow file of a sheet-music marketplace: the identifier of the company's own account at Anthropic. The developer has searched old emails and asked two colleagues, with no result.

The value he needs is the Anthropic organization ID, a prerequisite for Workload Identity Federation (WIF) with GitHub Actions. WIF is how a workflow exchanges its GitHub-signed identity token for a short-lived Anthropic access token and calls the Claude API. The ID is shown in the Claude Console on the Organization page, at `platform.claude.com/settings/organization`.

He copies it from that page and sets it as an environment variable on the job, replacing the placeholder zeros:

```yaml
env:
  ANTHROPIC_ORGANIZATION_ID: 00000000-0000-0000-0000-000000000000
```

The setup also calls for permission to create service accounts, federation issuers and federation rules in that same organization.